**Choosing a Claude artifact template**

Templates are starting points for artifacts, the shareable work Claude builds beside a conversation. Pick one by what you need to deliver.

**A written document with collaborators.** Docs makes living documents that you write with Claude and your team in real time. They export to Word, PDF, Markdown, and Google Docs.

**A presentation.** Slides builds decks from notes, reports, or work already in the chat. You can edit and present without leaving Claude, then export to PowerPoint or PDF or send editable files to Google Slides.

**A visual.** Design covers visuals, mockups, prototypes, one-pagers, and landing pages, exported as a .zip, PDF, PowerPoint, or standalone HTML, or sent straight to another tool. Designs and decks can both use a design system, so new work picks up your colors, fonts, and components.

**A view of your data.** Data builds dashboards, data stories, narrated short videos, and letters from your data platforms or connected apps such as Salesforce. Claude writes the queries, and every chart displays its query and last refresh time. It needs Pro, Max, Ultra, Team, or Enterprise. On Enterprise it turns on by default on November 20, 2026, unless an owner has already saved a setting.

**A spreadsheet or a shared board.** Sheets gives you formulas across tabs in cells that you and Claude both edit. Whiteboards gives you, Claude, and your team a board for thinking through ideas. Both are in beta on Pro, Max, Ultra, Team, and Enterprise.

**An animation.** Motion, in beta on Team and Enterprise only, builds animated explainers, charts, and walkthroughs from your content and exports MP4 video. Ask for a change to one word, number, or timing, and the rest stays as it was.

Sheets, Whiteboards, and Motion are on by default on Team and off on Enterprise until an owner enables them.